Customers often reveal why they are sending an item back before anyone asks, and the single-loop support agent for the fictional Tamberwick Home is told to use those words. It maps what the customer has already said to the nearest of five values, which are `too_small`, `too_large`, `changed_mind`, `defective` and `other`, and it asks for a reason only if the customer offered no hint at all. This instruction appears in the `returns` skill of the support desk example in anthropics/single-agent-loop-kit, a GitHub repository from Anthropic.